A furniture maker's engineer wants the pods of the Claude Enterprise MCP tunnel stack to talk only to the servers Claude actually uses: an order server in the Helm release's own namespace and a supplier server in another.

The chart's egress policy does this. Turn it on in `values.yaml`:

```yaml
networkPolicy:
  egress:
    enabled: true
```

First confirm that the cluster's network plugin enforces NetworkPolicy, because otherwise the policy has no effect.

Then fill in `networkPolicy.egress.mcpServers` with care. While that list is empty, all pods in the release's namespace are allowed, which covers the order server. Adding the supplier server as the first entry ends that default. From then on, each MCP server that you route to has to be listed, so the order server needs its own entry even though it shares the namespace. Apply the change on a running install.